**If I enable EFS in a throwaway test workspace and later roll it back, does everything return to how it was?**

Access Transparency won't. That feature records Anthropic personnel access to the data it covers, and once it's on for a workspace it stays on. It's switched on workspace by workspace, so your test workspace gets it when you turn on Enterprise Frontier Safeguards (EFS, in beta) there. Attaching a customer-managed key to a workspace has the same effect, and the key attachment is itself permanent. Both actions trigger Access Transparency on Claude Platform on AWS, on Claude Platform, and on Claude Models on Google Cloud (Anthropic managed). On those last two, turning off Anthropic Human Review for a workspace triggers it as well.